A fitness app has a language dropdown in its settings. A user picks Portuguese, then types "squats 3x10" to the coaching assistant. That message says little about language, and the app never passed the dropdown value to Claude.

When users choose a language at runtime, the application should interpolate that choice into the system prompt and not leave Claude to infer it from the message. With the Python SDK and the Messages API, that is a formatted string in the `system` parameter:

```python
client = anthropic.Anthropic()
language = "Portuguese (Brazil)"  # from the user's settings

message = client.messages.create(
    model="claude-opus-5-6",
    max_tokens=1024,
    system=f"Always respond in {language}, regardless of the language the user writes in.",
    messages=[{"role": "user", "content": "squats 3x10"}],
)
```

Claude Opus 5.6 now receives the user's selection explicitly, in the place where an instruction stays stable across turns.